The administrator of a chemistry lab at a nonprofit institute is drafting next year's budget. The lab head has asked him what it would cost to give Claude to the researchers, including two heavy users who may need more capacity than the rest.

The Claude Team plan for scientists, announced by Anthropic on Aug 27, 2026, gives verified labs two kinds of seat, meaning one person's place on the plan. Standard seats are free. Premium seats come with 5x usage limits and cost $15 per month. These terms last for one year.

He can therefore enter nothing for the researchers on Standard seats and $15 per month for each Premium seat, which makes $30 per month for the two heavy users. The prices depend on the lab being verified, and Anthropic said it was opening 10,000 seats.